**Hiding a skill from the slash command menu**

Skills stored in `/skills/` directories started showing up in Claude Code's slash command menu by default on January 7, 2026, with version 2.1.0. No setting was needed to get a skill listed. An author who wanted a particular skill left off the menu opted out through that skill's frontmatter, the settings block heading its file, by adding one line:

```yaml
user-invocable: false
```